**Glossary of access terms for Claude Platform on AWS**

These entries define terms as they apply to Claude Platform on AWS, where Anthropic operates the Claude Developer Platform through AWS infrastructure.

**Assumed role / instance metadata.** The final step of the chain that the SDK client follows to find AWS credentials. Constructor arguments, environment variables and the shared profile all outrank it.

**Autonomous run.** A stretch in which a Managed Agents session works without receiving user events. On this platform it can last 6 hours at most, and then the session needs reauthentication.

**Endpoint.** The URL that requests go to, shaped as `https://aws-external-anthropic.{region}.api.aws/v1/...`. The AWS region is embedded in the hostname, between `aws-external-anthropic` and `api.aws`.

**Shared profile.** The third place the client looks for AWS credentials. It yields to explicit constructor arguments and to environment variables, and it takes precedence over an assumed role or instance metadata.

**Short-term API key.** An alternative to SigV4, the AWS signing scheme, for settings in which signing is impractical, for instance a browser or a simple script. It is passed to the client as `api_key` and is valid for 12 hours at the longest.

**Token-generator package.** The per-language package used to mint a short-term API key.

**User-role event.** An event sent to a Managed Agents session in the user role. Any such event continues a session that has reached the 6-hour limit on autonomous running. That limit concerns the session, whereas the 12-hour ceiling concerns a short-term API key, so the two figures should be tracked separately.